**Design note: why a self-hosted Claude Managed Agents restore uses two databases**

Self-hosted Claude Managed Agents, for which your Anthropic account team handles access requests, restores a backup in two stages. The backup is loaded into a database of its own, with `_restored` added to the name, and the databases are later swapped by renaming. Four properties follow from this design.

**Failure is isolated.** After clients and self-started workers are stopped, the load writes to the second database, so a failed attempt can't harm the current one.

**Resources are doubled.** The current database stays until you delete it, so you need disk space for both. A Kubernetes deployment also needs a database administrator login for creating, renaming and deleting databases. The remaining inputs are the backup, its backup key, `age` 1.4.0 or later for decryption, and the old release's archive and settings with idle cleanup off.

**The new database starts open.** A freshly created database accepts connections from any PostgreSQL role, which can then read its live session text. Where the current database limits `CONNECT` or has default privileges, repeat those settings immediately after creating the second one.

**On Docker Compose, there is a way back.** Before the swap, you can abandon the restore and return to the new release. In the old Compose directory, run:

```bash
docker compose down
```

Then, in the new Compose directory, run:

```bash
docker compose up --build -d
```

Run both in the single terminal prepared for the restore. In that terminal, `COMPOSE_FILE` lists every Compose file if the stack has extra ones (`docker-compose.yml` and any `docker-compose.override.yml` included), and `COMPOSE_PROJECT_NAME` holds the project name if it is a custom one.